After a long call with a property manager, the owner of a commercial cleaning company has both a full written record of the conversation and a short recap. He is tempted to hand over only the recap and ask for a quote.

The proposal-builder skill in Anthropic's Small Business plugin points the other way. Its discovery extraction reference, which guides how Claude pulls job details from the owner's materials, calls call and meeting transcripts "the richest input." It tells Claude to read the whole transcript, because "the useful details are usually in the middle, not the summary." A remark made in passing, such as "We can only get in after 6," is the kind of detail the skill looks for, and it affects cost. The cleaning owner should therefore supply the complete transcript.